**Adding an automated pipeline to a workspace**

Ansel, a DevOps engineer at a retailer, wants the nightly build pipeline's service account to belong to a workspace on the Claude API. He also wants to see which service accounts are there already. He has an Admin API key at hand and plans to use it.

The endpoints are List Service Account Workspace Members and Create Service Account Workspace Member, which share a path:

```
GET  /v1/organizations/workspaces/{workspace_id}/service_accounts
POST /v1/organizations/workspaces/{workspace_id}/service_accounts
```

`GET` lists the members and `POST` creates one. Ansel's key will not work, because Admin API keys are not accepted on either endpoint. Both require an OAuth access token with the `org:admin` scope. He can obtain one from `ant auth login --scope org:admin` or from a workload identity federation rule, and then make the two calls with that token.